**Memo to the platform team: header contract for the outbound proxy**

Our Python services will reach Claude Models on Google Cloud (Anthropic managed) through your proxy, which attaches the access token. This memo lists what each side must do.

*Proxy side.* Add an `Authorization: Bearer` header to every request. The value is a Google OAuth 2.0 access token with the `https://www.googleapis.com/auth/cloud-platform` scope. Do not add an `anthropic-workspace-id` header, because requests to this offering must not carry one. The workspace ID is part of the URL.

*Service side.* Each client sets `skip_auth`, after which it sends no `Authorization` header:

```python
from anthropic import AnthropicGoogleCloud

client = AnthropicGoogleCloud(skip_auth=True)
```

The setting can't be combined with credential options, so a token provider or Google credentials object has to be removed from the constructor. Other languages name it `skipAuth` (TypeScript, PHP), `SkipAuth` (Go), `.skipAuth()` (Java), `GoogleCloudClientOptions.SkipAuth` (C#) and `.auth(Auth::None)` (Rust).

*Permissions.* Google Cloud's gateway at `claude.googleapis.com` checks the credentials and the caller's IAM permission, and then forwards the request to Anthropic, which validates it. A caller lacking the permission that the request needs receives HTTP 403 from Google Cloud. Please grant the necessary IAM roles to the identity whose token the proxy attaches.

*Out of scope: the `ant` CLI.* It has no setting to skip authentication, so this arrangement doesn't cover it. Its users should also leave `ANTHROPIC_WORKSPACE_ID` and `--workspace-id` unset, since the CLI would send that value as the forbidden header. The correct settings are `ANTHROPIC_GOOGLE_CLOUD_WORKSPACE_ID` or `--google-cloud-workspace-id`.